**Zoom Meeting SDK account errors 103024, 103025, 103039 and 102016/103014**

Error 103024 in the Zoom Meeting SDK means that the account does not support the requested feature, so the account's features should be verified. Error 103025 means that the account does not support call out, and the call out feature is the thing to verify. Error 103039 means that the account is in the blacklist. Error 102016/103014 means that the account is restricted. For those last two, the partner-built Zoom plugin's Windows troubleshooting guide (v6.7.2.26830) says to contact support.